Two managers in the same fantasy-football league open the draft assistant at once, and one of them starts getting failed requests. The app runs on Claude Opus 5.5 through the Claude API and stores chat history under the league ID. The failures read `kind=unrelated` and `pattern=foreign_prefix`.

Those values come from the preserved-thinking check. On Claude Opus 5.5, each `thinking` block carries a `signature` recording the conversation that produced it, and the API verifies that record when the block comes back. This combination of values means a block belongs to a different conversation altogether. Here, one manager's reasoning is being replayed inside the other manager's chat.

Searching for an edited earlier turn will find nothing, because the bug lies in how sessions are keyed. Give each conversation its own storage key, so that a request only ever carries blocks from its own history.